An operations lead trying out a store-management assistant types an approval for a restock into the chat and sees that nothing has changed. In the ACME retail example of Anthropic's anthropics/commerce-agents repository, that is the default behavior. The merchant portal stages a change, such as a restock, listing fix or promotion, and displays it on a preview card. By default only the button on that card applies it, and a message in chat does not.

He has two options. He can press the button on the preview card. Or, if he wants an approval given in the conversation to be enough, he can use this setting:

```bash
MERCHANT_REQUIRE_HOST_APPROVAL=0
```

With that value in place, a chat approval applies the staged change. Without it, the card's button remains the way changes go live.